A helper function at an escape-room booking company fetches the networks permitted to call Claude and returns a plain list of strings. It discards everything else in the response, and the developer now wants to build an "add a venue" command on top of it.

The helper throws away a value that the write needs. In the Python SDK, the IP allowlist Admin API (beta) is read with `retrieve()`, whose result exposes `ip_ranges` and `ip_ranges_version`, a value that identifies this particular list. Both fields are required on `update()`, so the version has to travel from the read to the next write:

```python
client = anthropic.Anthropic()

allowlist = client.beta.organization.ip_allowlist.retrieve()

updated = client.beta.organization.ip_allowlist.update(
    ip_ranges=[*allowlist.ip_ranges, "192.0.2.0/24"],
    ip_ranges_version=allowlist.ip_ranges_version,
)
```

The existing ranges are sent again because a write replaces the whole list and removes any range left out.